A detective working a fraud case learns that a suspect may have held a Claude account. He has been hunting for a switchboard number and is thinking of mailing a letter to a corporate office.

Anthropic takes law enforcement requests for records by email, at the address it gives for this purpose in the Claude Help Center. The route comes with a condition: the sender must be a law enforcement agent who is authorized to gather evidence in connection with an official investigation. The detective meets that condition because the case is official and evidence gathering is assigned to him. His email should identify his agency and himself, describe the legal inquiry, and attach relevant documentation such as a subpoena or warrant. Anthropic PBC discloses account records solely in accordance with its Terms of Service and applicable law.